**Smallest Ruby setup for traced Claude API calls, in three parts**

Three parts, in order, make up the shortest route to OpenTelemetry tracing with the Anthropic Ruby SDK.

1. Load both libraries with `require "anthropic"` and `require "opentelemetry/sdk"`.
2. Configure OpenTelemetry in a block that registers a span processor, the component that passes spans on to an exporter.
3. Create the client, passing nothing about tracing.

```ruby
require "anthropic"
require "opentelemetry/sdk"

OpenTelemetry::SDK.configure do |config|
  # config.add_span_processor(...) with the processor of the application
end

client = Anthropic::Client.new
```

Part two is `OpenTelemetry::SDK.configure` calling `config.add_span_processor`, and part three is a plain `Anthropic::Client.new`.